**Q: I have a table of inputs and want to write each Claude batch outcome back to the right row. How do I link them, and what states can come back?**

Link them with `custom_id`, the label you gave each request. In the Anthropic Python SDK, every item from the Message Batches API's `results` call exposes it as `result.custom_id`. The outcome is `result.result.type`, which takes one of four values:

```python
for result in client.messages.batches.results(message_batch.id):
    match result.result.type:
        case "succeeded":
            print(result.custom_id, "ok")
        case "errored":
            print(result.custom_id, "failed")
        case "canceled":
            print(result.custom_id, "canceled")
        case "expired":
            print(result.custom_id, "expired")
```

`message_batch` is the batch you created. The `match/case` syntax needs Python 3.10 or later. On earlier versions, write the same four branches as an `if/elif` chain.